Two SDKs are needed, not one, before TypeScript code can use Anthropic's helpers for converting Model Context Protocol (MCP) tools, prompt messages and resources into Claude API types. One is the Anthropic SDK, published as `@anthropic-ai/sdk`. The other is the MCP SDK, published as `@modelcontextprotocol/sdk`. A single npm command adds the pair for these client-side MCP helpers:

```bash
npm install @anthropic-ai/sdk @modelcontextprotocol/sdk
```